**MCP server routed, authorization server not**

A Claude Enterprise MCP tunnel has a route to an MCP server, but that server's OAuth authorization server sits on the internal network with no route of its own. Sign-in needs one. The same is true of an authorization server whose source-IP allowlist shuts Anthropic out. In both situations, with the route missing, skip the usual custom connector steps in claude.ai and follow a different procedure in their place: setting up OAuth sign-in through the tunnel.